**Tidying the history after a summary can cost you thinking**

Small cleanups are tempting once a `claude-fable-5-2` conversation has been compacted through the Claude API (beta header `compact-2026-09-04`). A developer might fix a typo in a retained turn, paste one already-summarized message back for context, drop the message right after the cut, or slip a note in there. Each of these violates what preserved thinking requires for the retained thinking blocks to stay valid. The requirement is that kept turns directly follow the summarized messages and go out exactly as they appear in your history.